**When a user forgets a slash command's argument**

Running `/review-pr` in Claude Code without a number leaves the command with nothing to review, and a usage message tells the user what was expected. One example written for that situation wraps both outcomes in a single construct:

```markdown
$IF($1,
Review PR #$1,
Please provide a PR number. Usage: /review-pr [number]
)
```

It accompanies a broader set of recommendations: validate required arguments, offer defaults, document the format, and handle edge cases such as absent or invalid input. These are the argument handling best practices in the command-development skill of Anthropic's plugin-dev plugin.